Creating a work order, searching work orders and marking one as complete are the actions named by three tools in a Claude plugin: `rfm_connectai_create_work_order`, `rfm_connectai_search_work_orders` and `rfm_workorder_mark_work_order_as_complete`. Two further tools have autocomplete in their names, `vn_mcpframework_get_autocomplete` and `vn_mcpframework_list_autocomplete_types`. Together, these five make up the tool list shown for Yardi Virtuoso on its Claude marketplace page.